Following a teammate's handwritten setup notes, the developer of a pub trivia app reaches the line "pick our key for the workspace" and gets stuck. Her Claude Platform workspace shows nothing to pick. She reloads the page and wonders whether the notes are out of date.

The control that she is hunting for is the **Encryption key** setting, part of customer-managed encryption keys (CMEK), which use a key from the customer's own key management service. It exists only on a workspace that retains data, so a workspace that doesn't retain data leaves it out.

She selects **Standard data retention** for the workspace first, which is what the setting depends on. She should choose the key with care, because a workspace's key can't be replaced; a different key later means creating a new workspace.